Having brought three Slack channels under Terraform with Claude's settings intact, a developer at a wedding-planning marketplace turns to the workspace level and wonders whether it needs a different procedure.

The procedure in Anthropic's Terraform provider is the same, with two substitutions. The `import` block points to an `anthropic_beta_claude_tag_slack_workspace` address, and its ID is the `slws_` value that the Claude Tag API's List Slack Workspaces endpoint returns:

```hcl
import {
  to = anthropic_beta_claude_tag_slack_workspace.main
  id = "slws_..." # from List Slack Workspaces
}
```

The developer runs `terraform plan -generate-config-out=workspace.tf` so Terraform writes a resource block with the stored settings, reviews the generated file, runs `terraform apply`, and can then delete the `import` block. Importing keeps stored values that a hand-written block's first apply would clear for good if it omitted them. The Claude Tag API is a beta limited to Claude Enterprise organizations.